Near-identical results of 57.0% and 56.8% came out when all 50 research tasks were counted and each refused or stopped attempt received 0; the 0.2-point gap had a 95% interval of -5.5 to 5.9. Restricting the comparison to the 44 tasks that were answered by every setting and fully graded widened the gap to 5.2 points (4.0 to 6.5), at per-task costs of $6.10 USD and $1.13 USD. The costlier model was Claude Fable 5.1 and the cheaper was Claude Sonnet 5.5, both at `high` effort, in Anthropic's DeepResearch Bench II runs of November 3, 2026.